Before switching on a secret that a teammate handed in, Rashid, an organization owner at a game studio, wants to know what kind of secret it is and which servers it can be sent to. So far he has asked over chat.

The Compliance API already records those details. A credential submitted through an agent proxy provisioning link, the one-time link that lets a non-owner add a credential to an agent proxy profile, produces a `ccr_agent_proxy_provisioning_link_submitted` activity:

```
GET /v1/compliance/activities?activity_types[]=ccr_agent_proxy_provisioning_link_submitted
```

In the result, `credential_type` gives the kind of credential, such as `"bearer"` or `"basic"`. The `host_constraint` array lists the host name patterns the credential may be sent to; it is optional and may be missing. The fields `credential_id`, `link_id` and `profile_id` identify the credential, the link and the profile in which the credential was created.